A valid model pairing doesn't guarantee that an advisor tool (beta) request succeeds. Claude Haiku 4.5 as the executor, the model doing the task, accepts Claude Opus 5.6 as the advisor that guides it, yet the request still fails when the organization or workspace falls short of the data retention requirement for Opus 5.6. Meeting it means 30-day data retention, unless the organization qualifies for zero data retention with such models. The rule applies because Claude Opus 5.6 is a Covered Model.